**Decision Guide: Keep Claude's New Look or Switch Back?**

The new look is a beta layout for Claude on the web and Claude Desktop, rolling out gradually on Free, Pro, Max, and Ultra plans and unavailable on Team or Enterprise. Having it doesn't alter your chats, projects, artifacts, plan, or models, so the choice is about navigation.

**If you depend on sections**, the headings you make to group sidebar items, consider staying. Switching back keeps your chats and pins, but on some plans sections are hidden until you return to the new look.

**If you want the old look on one device only**, note that Claude saves the layout choice and sidebar setup to your account. Your other devices, iPhone and iPad included, switch back along with your computer.

**If the side menu in Claude for iOS is what bothers you**, try adjusting it first. This menu may appear for new-look users on iOS 26 or later with the latest app version, in a gradual rollout. Touch and hold an item to move it up, down, or into a section, and tap "View all" or "Show more" for older chats. Projects added to a section appear with your pins, and apps don't show in sections. Turning the menu off means switching back on your computer.

**To switch back**, on a computer click your initials or name in the lower left corner, select "Back to the old look," and click "Switch back." To reverse that, pick "Try the new look" from the same menu in each browser where you switched back.